**A bootstrap file, read one statement at a time: console spans for the Anthropic PHP SDK**

Three statements are enough to make a PHP program print an OpenTelemetry span, a timed record of an operation, for its Anthropic SDK calls.

```php
use Anthropic\Client;
use OpenTelemetry\API\Trace\Propagation\TraceContextPropagator;
use OpenTelemetry\SDK\Sdk;
use OpenTelemetry\SDK\Trace\SpanExporter\ConsoleSpanExporterFactory;
use OpenTelemetry\SDK\Trace\SpanProcessor\SimpleSpanProcessor;
use OpenTelemetry\SDK\Trace\TracerProvider;

$tracerProvider = new TracerProvider(
    new SimpleSpanProcessor((new ConsoleSpanExporterFactory())->create()),
);
Sdk::builder()
    ->setTracerProvider($tracerProvider)
    ->setPropagator(TraceContextPropagator::getInstance())
    ->buildAndRegisterGlobal();

$client = new Client();
```

**Statement one** is easiest to follow from the innermost parentheses outward. `ConsoleSpanExporterFactory` creates an exporter, `SimpleSpanProcessor` receives that exporter, and `TracerProvider` receives the processor. With this arrangement every span is written to the console.

**Statement two** is a builder chain on `OpenTelemetry\SDK\Sdk`. Its first link, `setTracerProvider()`, takes the provider from statement one. Its second link supplies a propagator, the component that carries trace context in request headers. That link is there because OpenTelemetry for PHP, when it is assembled in code as it is here, registers no propagator by itself. The last link, `buildAndRegisterGlobal()`, makes the whole configuration global.

**Statement three** constructs `Anthropic\Client` with empty parentheses. No tracing options are handed to the client in this setup.

The position of this file in the program's startup matters. The tracer provider must already be registered when the first call that should be traced is made, so load the file before any code that sends requests to the Claude API.